Dispatchers at a courier company want their routing agent, built on the Claude API with Claude Fable 5.2, to hear "Bridge Street is closed right now" once, just after a traffic lookup. The developer injects the note and strips it on the next request. Fable 5.2 has preserved thinking, which checks each `thinking` block against the conversation that produced it, so the strip costs the reasoning after that point.

A turn-scoped system message fits. It is appended after the `tool_result` message it applies to and requires the beta `mid-conversation-system-clear-at-2026-08-21`:

```json
{"role": "system", "clear_at": "next_user_message", "content": "Bridge Street is closed right now."}
```

The message clears at the next user message, and the application leaves it in the history unchanged. One model needs restraint: on Sonnet 5.5, do not send such a reminder, in any form, after every tool result.